A finance manager opens a combined overview of several leases and is puzzled to see a span of amounts for the deposit and two company names under one role. Output of this shape appeared in the Claude Cookbook guide "Summarization with Claude" (August 7, 2024). Its Python meta-summarization example concatenates three related subleases, summarizes the chunks with `claude-haiku-5-5`, and merges those summaries with `claude-sonnet-5-5`. The printed result gave some values as ranges and listed several companies in one role:

```
- Sublessee: NanoSphere Solutions, Inc. and Quantum Dynamics, LLC (California LLC)
- Description: Approximately 15,000-25,000 square feet of office and laboratory space
- Security Deposit: $450,000-$787,500
```

That overview covered the three agreements together and did not tie each figure to one agreement. For the deposit of a particular sublease, the manager can summarize that document on its own.